A cost spreadsheet that multiplies every model's base input price by 10% to get the cache read price will be wrong for eight Claude models. It doubles the true figure for Claude Sonnet 5.6, Claude Sonnet 5.5, Claude Opus 5.6 and Claude Opus 5.5, which pay 5%. It quadruples the figure for Claude Fable 5.1, Claude Mythos 5.1, Claude Fable 5.2 and Claude Mythos 5.2, which pay 2.5%. The 10% share is only the general rate for prompt caching reads.